**Q: My server logs say the OAuth request finished successfully, but Claude reported a failed connection. How long does Claude actually wait?**

Claude applies two limits to a remote MCP server's OAuth endpoints:

- **10 seconds** for a response from your discovery, registration, and token endpoints
- **30 seconds** for refresh token requests

When no response arrives inside the window, Claude treats the flow as a failure, even if your server eventually completes the request. A success in your logs can therefore sit next to a failure in Claude, so compare the request's duration with the limit that applies to it. Aim well under both numbers. The limits are the same for claude.ai, Claude Desktop, Claude mobile, Claude Code, and Cowork.